**`CLAUDE_CODE_DISABLE_FILE_CHECKPOINTING`**

`CLAUDE_CODE_DISABLE_FILE_CHECKPOINTING` disables file checkpointing in Claude Code when set to `1`. With checkpointing off, the `/rewind` command is not able to restore code changes. Claude Code also has a `fileCheckpointingEnabled` setting for the same feature, and this environment variable overrides it, so the variable wins when the two disagree.

```bash
export CLAUDE_CODE_DISABLE_FILE_CHECKPOINTING="1"
claude
```